**Users sometimes put `---` lines in the markdown part of my plugin's settings file. I'm guessing the usual sed one-liner for frontmatter doesn't account for that?**

That guess is right. The plugin-dev toolkit's plugin-settings reference flags the frontmatter-extraction `sed` command under ignoring edge cases, because it assumes the file contains exactly two `---` markers. For extracting the markdown body of a Claude Code plugin's `.claude/plugin-name.local.md` file, the reference recommends an `awk` command that handles `---` lines appearing in the body:

```bash
# BAD: Assumes exactly 2 --- markers
sed -n '/^---$/,/^---$/{ /^---$/d; p; }'

# GOOD: Handles --- in body
awk '/^---$/{i++; next} i>=2'  # For body
```

The ralph-loop plugin's Stop hook uses this `awk` command to read its prompt from the body.